**Why only gateway-issued tokens belong in the Claude Office add-in**

Raw cloud-provider credentials should not be typed into Claude for Microsoft 365 when you connect through an LLM gateway; enter only a token that the gateway issued. The reason is where the add-in runs. Inside Excel, PowerPoint, Word, and Outlook it lives in a sandboxed iframe, which puts the OS keychain out of reach, unlike in Claude Code. What you enter is never synced to Anthropic's servers and is saved on your machine in the browser's localStorage within that iframe.